Dana runs a small investigations team at a health insurer. She has a year of paid claims in one export and needs case files her investigators can work from. The fraud-detection skill in Anthropic's Claude for Healthcare plugin, published in the GitHub repository anthropics/healthcare, is aimed at payers like hers. It does fraud, waste and abuse (FWA) detection and turns a claims dump into investigator-ready referral packets.

The packets do not declare anyone guilty. The skill's README says its output is "Not a determination of fraud." Findings are worded as "indicators consistent with [scheme]" and are rendered only for review by a special investigations unit (SIU). The plugin is experimental and provided as-is for evaluation against test or sandbox systems. Dana installs it with:

```
/plugin marketplace add anthropics/healthcare
/plugin install healthcare@healthcare
```